**I expected an interface to implement for "one of several types" parameters, but `ToolUnionParam` is a struct. How do I construct one?**

No interface is involved. The Anthropic Go SDK represents a request union as a struct with one field per variant, each prefixed with `Of`. You pick a variant by setting its field:

```go
tool := anthropic.ToolUnionParam{
	OfBashTool20250124: &anthropic.ToolBash20250124Param{
		Type: "bash_20250124",
		Name: "bash",
	},
}
```

An illustrative union with `OfCat` and `OfDog` fields works the same way: `AnimalUnionParam{OfCat: &Cat{Name: "Whiskers"}}`. Only one variant field can be non-zero, and the SDK serializes that field into the request for the Claude API.